Whether a Claude Enterprise MCP tunnel's credential has leaked decides which procedure to follow. If it leaked, respond to it as a leaked credential, even when the tunnel is a research preview tunnel. If it did not leak and you need a new one, for example because it is nearing expiry, move all installs of the tunnel onto the new credential and have an Owner revoke the old one last. That second path is the procedure for replacing a connect token.